**Four shared traits, one reusable checklist**

Both models accept disabled thinking, forced tool choice and the `computer_20251124` tool. Both return narration between tool calls as `text` blocks, are available under legacy zero data retention, and cost the same. One of them is Claude Opus 5, so its route to Claude Fable 5.2 fits the other too. That second model adds further changes that win in any conflict, and its predecessors require extra steps. It is Claude Opus 4.8, and the ID to replace is `claude-opus-4-8`.